**Q: How do I emit a log message from an MCP tool handler?**

In TypeScript, send a notification whose method is `notifications/message`, with `level`, `logger` and `data` in its params. This is the example in the server-capabilities reference of the `build-mcp-server` skill, from Anthropic's `mcp-server-dev` plugin:

```typescript
await extra.sendNotification({
  method: "notifications/message",
  params: { level: "info", logger: "my-tool", data: { msg: "Processing", count: 42 } },
});
```

Python uses helper methods on the context object instead:

```python
await ctx.info("Processing", count=42)
```

Alongside `ctx.info`, there are `ctx.debug`, `ctx.warning` and `ctx.error`. The server declares `logging: {}` for this feature, and the client can filter the messages by level.